Moving a sub account's Zoom Room to another location, reassigning a parent location, or editing location settings, profiles and structure all rely on Zoom Rooms location APIs, as do adding and removing locations. Listing room devices and handling device profiles (create, get, update, delete) use the device APIs. In the classic scopes reference of the Zoom plugin's oauth skill (anthropics/knowledge-work-plugins), both groups appear under `room:master`, the OAuth scope for viewing and managing sub accounts' Zoom Rooms information.